**Does the problem only happen on Macs?**

A help desk technician at an architecture practice hears that Claude misbehaves in PowerPoint for some designers. He has been emailing each one to ask about their computer, Office build, file and exact request.

If the practice exports Office agents telemetry to a custom OpenTelemetry collector, the `agent.query` span, the root record of each user turn, answers those questions. Two [content] attributes, meaning user-generated data, appear in both Claude.ai Enterprise (OAuth) and direct provider deployments (Amazon Bedrock, Google Vertex AI, gateway):

- `user.message`: the user's prompt, limited to the first 4000 characters
- `document.url`: the URL of the open Office document

The span also carries `session.id` (an opaque session identifier), `agent.selected_model` (the model the user selected for the session), `office.platform` (PC, Mac, OfficeOnline, iOS, Android or Universal) and `office.version` (the Office build number). He groups the affected turns by `office.platform` and `office.version`.